**Code Review: A Message Request with the Anthropic SDK for C#**

Submitted change, which calls the Claude API through the official C# SDK:

```csharp
AnthropicClient client = new();

MessageCreateParams parameters = new()
{
    MaxTokens = 1024,
    Messages = [new UserMessageParam("Hello, Claude")],
    Model = Model.ClaudeOpus5_6,
};

var message = client.Messages.Create(parameters);

Console.WriteLine(message);
```

**Comment 1, request object: approved.** `MessageCreateParams` is the right type for describing a message request in this SDK. The change fills in `MaxTokens` (1024), `Messages` and `Model`, and hands the whole object to the client as one argument.

**Comment 2, user message: approved.** The greeting is wrapped in `new UserMessageParam("Hello, Claude")`, which creates a user message. It sits inside square brackets because `Messages` is a list, here with a single entry.

**Comment 3, model selection: approved.** The model is chosen on the request through the `Model` property, set to `Model.ClaudeOpus5_6`. A reviewer who wants to know which model this code calls can read it directly from the parameters.

**Comment 4, the call: change requested.** `client.Messages.Create` is meant to be awaited, and this line omits `await`. As written, `message` is not the awaited result, so the final line would not print the message returned by Claude. Replace the last two statements with:

```csharp
var message = await client.Messages.Create(parameters);

Console.WriteLine(message);
```

With `await` added, the change is ready to merge.